Keeping a credential in a vault and managing it as Terraform code is the job of one resource in the Anthropic Terraform provider (`anthropics/anthropic`), which is beta pre-release software. Responses about such a credential never include its sensitive fields. A configuration names the vault that should hold the credential and describes how it authenticates, and the resource type used for this is `anthropic_beta_vault_credential`.